**Q: Our vendor wants us to sign a JWT and trade it for an access token. Can a Claude Tag Bundle credential handle that, and how do I set the claims?**

Yes, with `auth.type` set to `"oauth2_jwt_bearer"`. Claude Tag gets an access token using a signed JWT (RFC 7523) and sends that token to the service. The `token_endpoint` field is the HTTPS URL that exchanges the JWT for the access token.

Four fields map to JWT claims: `audience` sets `aud`, `issuer` sets `iss`, `scope` sets `scope`, and `subject` sets `sub`. Null for `scope` or `subject` sends no such claim. When you change any of these through the Claude API's beta Update Bundle Credential endpoint, include `private_key` too. Fields you leave out stay unchanged.